**Why gateway spend figures are estimates**

The spending that a Claude apps gateway counts for a developer is an estimate in USD, and billing calls for a reconciliation with the provider's own usage reporting. Tokens are sometimes approximated too: a stream that finishes without final token counts from the upstream has its output estimated at roughly four characters per token. The component doing this work is the usage meter, which prices every response from its token counts and updates the daily, weekly, and monthly counters.